Knowing that a Claude model supports thinking does not reveal which thinking types it accepts. Claude Opus 4.8 (`claude-opus-4-8`) shows the difference: the Models API reports thinking as supported and `adaptive` as supported, while `enabled` is reported as unsupported. The per-type flags sit under `types`, beside the overall `supported` flag, in `capabilities.thinking`. In the Anthropic Python SDK:

```python
m = client.models.retrieve("claude-opus-4-8")
if caps := m.capabilities:
    caps.thinking.supported                  # True
    caps.thinking.types.adaptive.supported   # True
    caps.thinking.types.enabled.supported    # False
```